**Q: Weekend hackathon coming up, and I've only got $3 set aside to play with the Claude API. Can I load just that much?**

No, $3 is under the floor. Credit purchases for the Claude API start at $5 USD, so plan on at least that amount. You buy them in the Claude Console on the Billing page, `platform.claude.com/spending/billing`. Don't count on starter credits to cover the weekend, because new accounts don't receive any and the API has no free tier or self-serve trial. One alternative to check before you pay: Claude Max, Ultra, and Team plans include monthly API credits, which you can claim if you subscribe to one of those plans.